**`extra_presentation_tools` in anthropics/commerce-agents**

`extra_presentation_tools` is how a `PresentationExtension`, a vertical-specific UI component packaged as a tool, is passed to `ShoppingAgent` or `MerchantAgent` in the anthropics/commerce-agents repo. A working use appears in this file:

```text
examples/travel/api/main.py
```

The Agent SDK and MCP paths take a different route. There the developer subclasses the toolset or passes `executor_class=`, so that the executor receives the extension as `extensions`.